A data engineer named Hana runs one Claude Code session with permissions bypassed so it can churn through a long migration unattended. Her other sessions can send it messages, and she wonders whether one of them could steer the unsupervised session without her seeing it.

Claude Code 2.1.224, released on August 7, 2026, addressed this when it added two settings, `crossSessionInbound` and `dialogExpiry`. A cross-session message is one that a Claude Code session sends to another. Under that release, such a message addressed to a session running with bypassed permissions was held until you approved it. Messages going to any other session were delivered automatically.

For Hana, a note sent to the migration session waits for her approval, while her ordinary sessions receive their messages with no extra step.